Tomás is a computer science student building his first Mac app that joins Zoom calls. Facing hundreds of pages of technical listings, he has no idea where to start reading.

The macOS Reference Map in the partner-built Zoom plugin for Claude (anthropics/knowledge-work-plugins) names a short set of key entry pages into the API reference for the Zoom Meeting SDK for macOS:

- `annotated.md`
- `classes.md`
- `files.md`
- `hierarchy.md`
- `functions*`
- `globals*`
- `pages.md`

Two of the seven items, `functions*` and `globals*`, end in an asterisk and stand for groups of pages, while the other five are single files. With 528 API reference pages captured in the map's crawl, Tomás can begin from these seven entries instead of opening pages at random. The reference's listed address, https://marketplacefront.zoom.us/sdk/meeting/macos/annotated.html, is itself the annotated page.